"Show the newest messages first" seemed like the right default for an IT helpdesk console that previews employees' Claude Code conversations. It works until a support agent opens a session that ran for days, and the preview fails with a 400 saying the page is too large to read.

The console calls the Compliance API's local session messages endpoint, which serves Claude Enterprise transcripts of sessions run on users' machines. On a very large session this 400 can occur, and the request should not be retried. Because the failing call used `order=desc`, the fix is to read the session oldest first from its first page, with neither `order` nor `page`, and a client request timeout of at least 5 minutes.

```bash
curl --fail-with-body -sS --max-time 300 \
  "https://api.anthropic.com/v1/compliance/apps/sessions/local/$SESSION_ID/messages" \
  -H "x-api-key: $ANTHROPIC_COMPLIANCE_ACCESS_KEY" \
  -H "anthropic-version: 2026-10-21"
```

If an oldest-first page fails the same way, the "Transcript page too large" entry in the Compliance API errors guide covers the next step.